**Eight columns and a 900px minimum**

On a narrow viewport, a 900px minimum width lets a wide table scroll horizontally. The table in question has eight columns. Two identify the row (Wallet, Platform), two report the gap (Fiat gap (USD), Token gap), two show balances (On-chain bal., Calculated bal.), and the last two are Pending txs and Actions. One such table appears in every asset group of the reconciliation dashboard produced by tres-recon-gaps, a skill of the TRES Finance plugin for Claude Code.